The Binder Gauntlet guide, which accompanies Anthropic's skill for designing de novo miniprotein binders, gives one rule for the target sequence: it should be the exact construct that would be expressed for an assay. Users supply it as a UniProt accession, residue range and FASTA file. The guide says to settle this choice before anything else, and its reason is that every score in the run uses this chain.